Imagine a Git server whose certificate was issued by your company's own authority, and you want agents in self-hosted Claude Managed Agents to clone from it. Naming the host in `git.allowed_hostnames` is only part of the setup for that case. Before you apply the settings change, you also have to trust the private certificate authority that the host uses, as one of the steps for allowing the host.